**Product Legal: a Claude marketplace plugin for product counsel**

Product Legal is a plugin listed in the Claude marketplace for legal review of product work. Its listing describes four jobs. The plugin reviews product launches against the user's risk calibration, answers "is this a problem?" questions in minutes, checks marketing copy for claims that need substantiation, and flags upcoming launches that need legal eyes before anyone asks.

The risk calibration is the user's own standard for judging risk, and the plugin measures launches and questions against it. It is one part of the product counsel practice profile, the set of settings that describes how the user practices.

Seven skills make up most of the plugin:

- cold-start-interview
- customize
- feature-risk-assessment
- is-this-a-problem
- launch-review
- marketing-claims-review
- matter-workspace

An eighth component, launch-watcher, is included alongside them.

The practice profile is not fixed once it exists. The customize skill offers guided customization of the profile, so a user can change one thing, such as the risk calibration or the escalation contacts, without re-running the whole cold-start interview that sets the plugin up.

The job of checking marketing copy belongs to marketing-claims-review. This skill reads copy for claims that need one of three treatments: substantiation, reframing or cutting. A user calls it up with phrases such as "review this marketing copy", "check these claims" or "can we say this".